Ten days into a pause, an agent's sessions on a Docker Compose install of self-hosted Claude Managed Agents can already be past the default idle limit of 7 days, because idle time can count while the agent is paused. If the operator unpauses without resetting that time, the next check, whether the hourly one or the one at a restart, can remove the `/workspace` volumes that hold those sessions' files. The length of the limit comes from the `CMA_SANDBOX_WORKSPACE_KEEP` variable, set in `.env`.